**4,096 tokens and caching on Claude Haiku 4.5**

On Claude Haiku 4.5, content shorter than 4,096 tokens does not get cached by the Claude API. The tokens are totaled across every message and block that a developer is trying to cache, so several smaller blocks can reach the number together even if none does alone. The 4,096 figure should not be assumed for other Claude models, since the threshold varies by model. This threshold is the minimum content length for prompt caching, the feature that saves processing work for reuse.